Claude Science is Anthropic's AI workbench for every stage of scientific research. Anthropic describes the problem behind the product this way: a scientist's work is scattered across dozens of disconnected tools, databases and compute environments, and each transition between them is where time and context are lost. According to Anthropic, Claude Science is built to solve this toil.